**Q: What's a "ceiling" in openshell-policy?**

In the `openshell-policy` quickstart (anthropics/claude-quickstarts), which governs Claude Managed Agents running in NVIDIA OpenShell sandboxes, a ceiling is one file per kind of agent that states the most network access any session of that agent may ever hold. It lives under the agent's profile, written here as `<p>`:

```
policy/profiles/<p>/ceiling.yaml
```

A person writes the file and signs it. Nothing in the quickstart accepts a ceiling that is unsigned or that has changed since it was signed. OpenShell's own name for this file is a boundary policy, so both terms refer to the same thing.